**Q: We run C# and Ruby services with Claude's refusal fallback middleware, no streaming. If a retry errors, what do we end up with?**

Both SDKs continue to the next entry in the fallback list, but they finish differently when the last one fails.

In C#, the beta `BetaRefusalFallbackHandler` raises the last entry's error. It also makes one extra attempt in a narrow case: after a 400 error, a retry that had both a credit token and entry fields other than `model` is first resent once without the token.

In Ruby, the beta `Anthropic::BetaRefusalFallbackMiddleware` returns the refusal if the last entry fails. Your Ruby code should therefore check for `stop_reason: "refusal"`, while the C# code needs to catch the error.